The token budget for `SKILL.md`, the main file of an Agent Skill, is expressed in lines: keep the body under 500 for optimal performance. Content that doesn't fit belongs in separate files, arranged for progressive disclosure, which lets Claude load only what a task requires. A BigQuery Skill might keep an overview in `SKILL.md` and place details in `reference/finance.md`, `reference/sales.md` and `reference/product.md`. Those files use no context tokens until Claude actually reads them.